Searching through request code turns up nothing for an open-source maintainer who wants her issue-sorting assistant to stop asking for quicker responses. The assistant is built on Claude Managed Agents, and she is moving it from Claude Opus 5.5 to Claude Opus 5.6.

She needs to look at the agent's configuration. In Claude Managed Agents, the `speed` setting that selects fast mode sits inside the agent's `model` object. Removing `speed` from that object keeps a Claude Opus 5.6 agent at standard speed. The C# and Go SDKs capitalize both names, so developers in those languages remove `Speed` from the `Model` object.

Leaving the setting in place has consequences. If fast mode isn't available for the Claude Opus 5.6 request, `speed: "fast"` returns an error, and where Claude Opus 5.6 has fast mode, those requests are billed at premium prices.